**Connector use before and after a session starts**

A connector used early in a chat, before Claude has successfully run a Bash command or created or edited a file that UTC day, was in most chats counted on the `chat` side. Use after that moment went to `sessions`. Messages followed this before-and-after split too, which let `message_count` move up or down in each object. Adding both objects together could give a higher or lower `connectors_used_count` or `distinct_connectors_used_count`. This behavior came with the November 20, 2026 session counting change to `chat_cowork_unified_metrics` in List User Activity, part of the Claude Enterprise Analytics API.